**Briefing for platform teams: Statement Auditor scope, trust model and limits**

**What it is.** The `statement-auditor` directory, found under `managed-agent-cookbooks` in Anthropic's anthropics/financial-services repository on GitHub, is the Managed Agent cookbook for `POST /v1/agents`. A Cowork plugin called `statement-auditor` also exists, and the two share the same source. The repository's cookbook README describes this pattern for all its agents: analysts install the Cowork plugin, while a platform team deploys the Claude Managed Agent template behind its own workflow engine.

**What deployment requires.** Two environment variables must be exported first, `ANTHROPIC_API_KEY` and `NAV_MCP_URL`. Deployment is then a single command:

```bash
../../scripts/deploy-managed-agent.sh statement-auditor
```

Sample steering events are provided in `steering-examples.json`.

**What it trusts.** The template does not trust the generated statements. The upstream system that creates them lies outside the template's scope, so they are handled as untrusted documents. Isolation is arranged in three tiers, named `statement-reader`, `reconciler` / Orchestrator, and `flagger`.

**What it does not guarantee.** The agent's output on LP (limited partner) statements is a recommendation, either pass or hold. Its README flags this point as "Not guaranteed" and assigns the last steps to people: human sign-off comes first, and IR (investor relations) distributes the statements afterward. A workflow built around the template therefore keeps a human sign-off between the agent's recommendation and distribution.